**A 403 when deleting a Claude Tag Bundle Domain can only come with one error code, something about my API key's scope, right?**

A missing-scope code exists, but it is one of four. The beta Claude API's Delete Bundle Domain method can return HTTP status 403 with any of these error codes:

- `api_key_scope_missing`
- `claude_tag_writes_not_enabled`
- `compliance_configuration_restricted`
- `organization_level_scoped_api_key_required`

To see which one you received, look at `error.details.error_code` in the response body before you change anything about your key. The request in question is `DELETE /v1/organizations/claude_tag/bundles/{bundle_id}/domains/{domain_id}`, and it can return the general Claude API HTTP errors in addition to these codes.